Someone who wants to find Box content, analyze it, or create with it while working in Claude has a plugin listed for that job. It appears among the plugins in the marketplace on claude.com, at https://claude.com/marketplace/plugins/box, and it goes by the name Box.